# Onboarding note for AWS teams: Claude Managed Agents and the Terraform provider

New engineers who work with Claude through AWS meet two similarly named offerings, and the Claude Platform Terraform provider treats them differently.

**Claude Managed Agents on Amazon Bedrock.** This offering launched in beta on December 1, 2026. AWS operates the service and bills the usage, and AWS IAM decides who has access. Questions about permissions therefore start with IAM, and the charges come from AWS.

**The Terraform provider.** Two days later, on December 3, 2026, Anthropic released a beta Terraform provider that manages Claude Platform resources as code. It installs from the Terraform Registry under this source address:

```
anthropics/anthropic
```

Its resources fall into two families:

- Organization resources, for example workspaces, service accounts, Workload Identity Federation issuers and federation rules.
- Claude Managed Agents resources, for example agents, environments, vaults and skills.

**Coverage depends on the platform.** At the beta launch, support on the cloud offerings looked like this:

| Offering | What the provider could manage |
|---|---|
| Claude Platform on AWS | Many of the resources, not the full set |
| Claude Models on Google Cloud (Anthropic managed) | Many of the resources, not the full set |
| Claude Managed Agents on Amazon Bedrock | Agents, memory stores and memories |

Before writing a module, identify which row applies. An engineer on Claude Managed Agents on Amazon Bedrock can plan for agents, memory stores and memories in Terraform. An engineer on Claude Platform on AWS should confirm each resource type against the provider's supported list, since "many" does not promise any particular one.